**My solstone journal lives on my own machine, but Claude gets to it through solstone.me. Doesn't that mean the service in the middle reads my entries?**

solstone says that it does not. solstone.me is the paid service that gives a solstone journal, kept on your own computer, an address Claude can reach when you use the solstone connector. Its role is to act as a relay. The wording in solstone's Claude marketplace listing is that "it relays what passes and can't read it." That statement is solstone's own claim about its service: traffic passes through solstone.me, and solstone.me cannot read the content.